Three identifiers point to the same area of Claude Platform. `SKILL.md` is the format used by the folders that make up a skill, `/v1/skills` is where the related API is found, and `skills-2025-10-02` marks an integration for which migration steps exist. A developer who meets any of them is dealing with Agent Skills or with the Skills API.